A flooring installer's app sends room dimensions to Claude Opus 5.6 and asks for the number of tile boxes, digits only, so that the value drops straight into a form field. Effort is set to `low` for speed. Most results are right, but an L-shaped kitchen occasionally comes back with the wrong count.

This is a known behavior of Claude Opus 5.6 with adaptive thinking, where the model decides per request whether to think. When asked for only a number at `low` or `medium` effort, it occasionally skips steps and miscalculates. Raising effort from `low` to `medium` alone leaves the app inside the affected range.

The way to prevent it is to have the model work out the calculation. The developer drops the digits-only instruction, asks Claude Opus 5.6 to go through areas, waste allowance and boxes, and reads the final figure from that answer.